The machine and burden line in the `quote-build` skill of Anthropic's Claude for Manufacturing plugin is machine time multiplied by a rate covering the machine's cost of ownership. The rate cites its source. The time cites its rung on the skill's hours ladder, the ranked list of evidence for hours, and it uses the same setup and run hours that the labor line used, never a second estimate of them.